**Q: I'm new to plugins. The Twilio one for Claude Code says it has "skills." What do those actually give a coding agent?**

Twilio Skills supply what the plugin's marketplace listing calls "procedural knowledge for AI coding agents." The listing breaks that into three parts: which APIs the agent should use, the order in which to use them, and what to avoid. Put differently, the skills hold know-how about the steps of a Twilio task, such as the sequence of API calls and the pitfalls along the way. They ship inside the Twilio plugin for Claude Code, together with the Twilio docs MCP server.